The returns and account subagents in the support-desk example of anthropics/single-agent-loop-kit both got the verdict "fold", with high confidence, from the 2026-10-08 audit. Folding moves a subagent's work into the main agent. The plan describes returns as a fixed procedure and a policy over three API calls, reading about 2.7k tokens per call, with nothing that needs its own context. It describes account as two lines of prompt over three API calls, at about 1k tokens per call.